`standard` is the only key name with special rendering in `lesson.json`, the lesson file of Anthropic's `k12-lesson-plan-creation` skill. It assembles the identity fields `standard_code` and `standard_text` from the `shared` registry into the target-standard callout. No other key name triggers special treatment, so items such as a vocabulary list, a misconceptions table or an exit-ticket sort are blocks that the author composes. The file `references/example_lesson.json` shows the patterns.